A retired bus driver wants a picture from his MegaScenes library to fill the big display in his living room. He doesn't know any technical vocabulary, and he wonders whether he has to phrase the request in some special way. The Image Upscaler plugin in the Claude marketplace includes a component called `image-upscaler`, and its description covers everyday wording. It is meant for use whenever a person asks for an image to be "upscaled, enlarged, enhanced, sharpened or made higher resolution, for print or a large screen." His wish for a bigger, sharper picture on a large screen falls within that description. The component makes the result as a finished file. With the plugin added to Claude, he can simply ask for the picture to be enlarged or sharpened for his screen.